A computer science student named Tomás learns best by taking apart something that already works. He wants to study one Claude Code extension from start to finish, without hunting across many directories for its pieces, and he would like an account of how its author put it together.

The `claude-code/mods/` folder of the anthropics/claude-code-playground repository is laid out for that kind of reading. It holds mods, which are plugins with a hooks module that can change Claude Code's behavior and draw their own UI. Every mod gets a single folder, and that folder is a complete plugin in itself. Inside it is a README that explains how the mod was built, based on the repository's `_template/README.md`. Tomás can open `claude-code/mods/replay-theater/`, for example, read the README there first, and then go through the plugin beside it.